An in-house patent counsel has a confirmed list of claim elements and a stack of product manuals, and she wants to know what will be done with each element. Step 3 (Map) of the patent workflow in the `/claim-chart` skill, part of Anthropic's litigation-legal plugin, has Claude run five actions for each element and each target, where a target is an accused product or a prior art reference:

1. Find evidence.
2. Quote it verbatim.
3. Characterize the mapping with a label such as `literal` or `partial`.
4. Assign a state per cell.
5. Flag open questions.

The open questions follow a set form: "This maps if [X]. Need [teardown / source code / deposition / expert] to confirm." That line tells her which condition a row rests on and what material would settle it.